Anthropic's 2026 Agentic Coding Trends Report places agentic coding in a long history of programming abstraction. It calls the current change in how people interact with computers one of the most significant since the graphical user interface. The report traces a line from machine code to assembly to C to modern high-level languages, and says each of these abstraction layers reduced the gap between human thought and machine execution. It names human/machine conversation as the most recent step in that evolution.